At a video game studio on Claude Enterprise, a tools developer wrote a script that flags unreleased character names. The studio wants those rules applied before Claude handles a prompt.

Inference hooks, available only to Claude Enterprise organizations, can do this, but the integration needs an AI security server: an HTTPS service that receives verdict requests and answers allow or deny. Building it has three parts:

- Implement the request and verdict schemas.
- Verify request signatures using the organization's signing secret. Rotation is an immediate cutover, although requests signed with the previous secret can still arrive briefly.
- Handle the operational semantics. For example, sustained server failures trip a circuit breaker, and Anthropic's recovery test request is a prompt that needs a valid verdict.

The endpoint must be an `https://` URL on port 443, publicly routable and reachable without redirects. Tunnel hosts such as ngrok are blocked.